**Token audience validation**

Token audience validation is the check by which a Model Context Protocol (MCP) server confirms that a token presented to it was issued specifically for its own use. In the 2026-07-28 MCP authorization specification this check is a MUST for servers. A related rule explicitly forbids token passthrough. MCP's Security Best Practices document explains why audience validation is crucial and why the passthrough prohibition exists.